**What you need before managing Claude Tag allow and block entries by API**

To add, read, change or remove the entries that let requests through to a host or block them for a Claude Tag Bundle, your organization must be on Claude Enterprise. Authenticate with an Enterprise Admin API key and include the Claude Tag API headers. The feature is still in beta, identified by the beta header value `experimental-claude-tag-2026-10-21`. The interface that does this work is the set of Bundle domain endpoints in the Claude Tag API.